ClickHouse, a database company, had turned nearly every stage of its software development lifecycle (SDLC) into an autonomous loop, co-founder and CTO Alexey Milovidov reported in Anthropic's "The Claude Code guide for startups" (August 20, 2026). Two purpose-built agents, designed to fix flaky tests and find missing test coverage, had become the #2 and #3 contributors to the ClickHouse repo. Operations are handled by a separate family of agents, and the team builds and iterates on those agents with Claude Code.